**Design review: a Claude API chat agent that resends its conversation uncached**

*Under review:* a retail support agent on Claude Sonnet 5 at default effort. It sends the full conversation on every turn without prompt caching, and the author proposes cutting cost by rewording the system prompt.

**Comment 1: add caching first.** The public tau2-bench harness, as shipped, behaves the same way and sends the whole conversation uncached each turn. Anthropic measured the fix on that benchmark's 114 retail tasks with Claude Sonnet 5 at default effort. The cached configuration, produced by the `cost-optimize` command, has two cache breakpoints: one on the system prompt and one on the latest message. Cost per task fell 72%, from $0.223 USD to $0.062 USD.

**Comment 2: read the pass rate carefully.** In that comparison, three runs each, the pass rate was 79.2% uncached and 76.0% cached. Every cached run scored at or below every uncached one. Still, the gap is under 4 tasks, and identical cached runs ranged from 85 to 93 of 114 across days. At that sample size the accuracy change was too small to measure.

**Comment 3: rewording is unlikely to be the saving.** In the first search that the Claude API skill's `hillclimb` command ran on this benchmark, going from Claude Opus 5 to Claude Sonnet 5 with caching on, effort and model choice produced the savings. Prompt edits altered behavior without a lasting gain. Cost per task on that workload depended on how many turns there were and on the cached prefix re-read each turn.

**Comment 4: rewording carries risk.** One edit tried there on Claude Sonnet 5 at `low`, transferring to a human only when asked, repaired its 3 target cases and broke 10 others. It scored 71.9% and was reverted.